The Claude Cookbooks contributing guide names two places to get help. One is GitHub Issues for the repository, at https://github.com/anthropics/claude-cookbooks/issues. The other is the Anthropic Discord, at https://www.anthropic.com/discord. Both are listed under the heading "Getting Help" in CONTRIBUTING.md, the guide's file in the anthropics/claude-cookbooks repository on GitHub.